Turning each `.zig` file into an `.rs` file with identical behavior took hundreds of parallel agents and two reviewers per file. Before that, a separate workflow had worked out the right Rust lifetime for each struct field in the Zig code, and afterward a fix loop kept going until the build and test suite were both clean. Once the port had landed, unnecessary data copies were addressed overnight, each with its own PR for final review. This is Anthropic's account of how Jarred Sumner rewrote Bun in Rust using dynamic workflows in Claude Code.